Work that Claude did in a Slack channel this morning won't be visible in the organization's Claude Tag analytics until tomorrow. Likewise, an admin who opens a new month before its first complete day finds nothing there yet. Both effects come from the daily refresh schedule of the Claude Tag analytics page at `claude.ai/analytics/claude-tag`, which updates its data once per day.